**Q: I've been avoiding `design delete` in the QuickDesign CLI since I assume it wipes the record permanently. Does it?**

No. `delete <id>` is a soft delete that sets `isArchived = true` on the design.

The other `design` commands for saved creatives are:

- `list`, which shows your designs most recent first and accepts `--limit`, `--offset`, `--category`, `--assets-only` and `--archived`
- `get <id>`, which returns the full row
- `download <id> -o <path>`, which saves the design's image or video to disk

These commands go directly to PostgREST using your user JWT (your login token) and RLS (row-level security), which scopes access to your user. They require `QUICKDESIGN_SUPABASE_ANON_KEY`, the Supabase API key, for which a production default ships in the binary.